`claude_plugin_archive_accessed` is an event on the Compliance API activity feed that can record the download of a plugin archive from a member's personal marketplace through Anthropic's Plugins API (Claude Enterprise organizations only). The event identifies the key, the plugin, the version and the member. It is written only while activity events are captured for the plugin's organization, and even then a record is not guaranteed. The Download Plugin Version Archive endpoint serves the files whether or not the download gets recorded.